A video-game strategy bot answers questions by having Claude open fan wikis and patch-note pages. Its developer is curious about the round trip: where the page text ends up, and whether the wikis themselves can keep a record of the visits.

The bot uses the web fetch tool in the Messages API. Fetched web content is returned in the API response, inside a `web_fetch_tool_result` block. The websites are a separate matter: publishers might retain request data, such as fetched URLs and request metadata, according to their own policies.

This holds even though web fetch is eligible for zero data retention (ZDR). That eligibility has its own limits. Restrictions apply to Covered Models, and `web_fetch_20260209` and later versions are not eligible for Legacy ZDR or EFS ZDR by default because they use dynamic filtering, which filters fetched content with code.